**What a benchmark is: tasks, answers and a score**

In the Claude Academy course AI Fluency for Scientists (beta), a benchmark is defined as a standard test for AI models. Every model receives the same test, which is what makes the scores comparable. A benchmark has three parts:

- **Tasks** are a fixed set of questions or problems.
- **Answers** are the correct results, one for each task, decided in advance.
- **The score** is the percentage of tasks that the model gets right.

Two science benchmarks from the course show how much the tasks can differ. GPQA tests expert knowledge. Its tasks are 448 multiple-choice questions in biology, physics and chemistry, and PhD-level experts scored 65% on it in their own field. SciCode tests the writing of research code. A model taking SciCode writes code to solve 80 research problems drawn from 16 fields, and that code is run against tests that scientists wrote.

Both are benchmarks, yet they measure different things. A score tells you only about what its benchmark tests: a GPQA result speaks to expert knowledge in multiple-choice form, and a SciCode result speaks to research coding. The course's advice follows directly from this, and it is to find out what a benchmark tests before trusting its score.